A data analyst is planning a dashboard on how customers interact with the company's Zoom virtual agent and asks what reporting data can be fetched, and whether any of those calls use a method other than a read. In the Zoom Virtual Agent API, the Report tag contains five operations, and every one is a GET request whose path begins with `/virtual_agent/report/`, according to the reference file in the Zoom plugin for Claude.

The five cover ZVA engagements, query details, variable details, surveys and transcripts, where ZVA stands for Zoom Virtual Agent. Three of them sit at or below `/virtual_agent/report/engagements`, and the other two end in `/surveys` and `/transcripts`. The analyst can plan each dashboard panel around one of these GET calls, all made against the base URL `https://api.zoom.us/v2`.